**Decision guide: `memories.create` or `memories.update`?**

Claude Managed Agents memory stores (public beta, header `agent-memory-2026-07-22`, set automatically by the SDK) hold text documents called memories that persist across sessions. Each memory has both a `path` and an ID beginning with `mem_`. Two Python SDK calls write memories from the host side, and they differ in how they address the target.

**Nothing exists at the path yet.** Use `create`, which is addressed by path. The store ID goes first, as a positional argument.

```python
mem = client.beta.memory_stores.memories.create(
    store.id,
    path="/preferences/formatting.md",
    content="Always use tabs, not spaces.",
)
```

**The memory exists and its text should change.** Use `update`, which takes the `mem_...` ID first and the store as `memory_store_id=`. Calling `create` again will not replace the text; an occupied path produces a `409` with `memory_path_conflict_error`, and the error's `conflicting_memory_id` identifies the memory already there.

**The memory should live somewhere else.** This is also `update`: supply a new `path` to rename or move it.

```python
client.beta.memory_stores.memories.update(
    mem.id,
    memory_store_id=store.id,
    path="/archive/2026_q1_formatting.md",  # rename
)
```

The destination has to be free. Moving onto a path that another memory holds fails with the same `409` `memory_path_conflict_error` that `create` gives.

**Both text and location should change.** One `update` call can carry `content` and `path` together.

In summary, paths identify where a new memory goes, while IDs identify which existing memory to mutate.